**Q: So I have this folder of customer call transcripts, and I'd love to turn it into something I can bring to our product review. I'm also tired of assembling metrics by hand every week. Is that the sort of thing Claude Cowork is meant for?**

Yes, Anthropic's Founder's Playbook uses both as examples. It recommends Claude Cowork for research, analysis, or a finished doc, deck, or spreadsheet built from your files and systems, because Cowork offers folder access, connectors, skills, and scheduled runs. The transcript folder can become a themed findings doc. The weekly chore can become a standing Monday-morning task that gathers metrics from your connected tools and places a weekly KPI (key performance indicator) brief in a shared folder. A third example is assembling a competitive landscape from a dozen vendor sites ahead of a fundraise.